Tomás builds a recipe-planning service and wants his existing agent to run on `claude-opus-5-5` without touching its prompt or tools. He also wonders whether he can blank the setting and let the platform pick for him.

The `model` body parameter of Update Agent in Claude Managed Agents (`POST /v1/agents/{agent_id}`, beta) handles the switch. It takes one of two forms: a model string, or a `model_config` object for additional configuration control. The string form is enough here:

```json
{
  "model": "claude-opus-5-5"
}
```

The prompt and tools stay as they are, because omitted fields are preserved. Blanking the setting is not possible, since `model` cannot be cleared. In later updates Tomás either leaves `model` out to keep the current model or sends a new value to change it.